A warehouse team runs a nightly cleanup script over the notes that its Claude Managed Agents inventory assistant keeps between sessions. The script reads a note, decides it is stale, and removes it. The worry is timing: a running session could rewrite the note between the read and the removal, and fresh information would be thrown away.

Managed Agents memory stores (public beta) handle this with a conditional delete. A memory is one text file in the store, and it carries a content hash, `content_sha256`. Passing `expected_content_sha256` to `memories.delete` makes the deletion depend on that hash, so the script supplies the value it saw when reading. In Python:

```python
mem = client.beta.memory_stores.memories.retrieve(memory_id, memory_store_id=store.id)

client.beta.memory_stores.memories.delete(
    mem.id,
    memory_store_id=store.id,
    expected_content_sha256=mem.content_sha256,
)
```

Note the name: updates use a `precondition` object, while deletes use `expected_content_sha256`.